The purpose of Claude Tag read-only mode is to help Claude keep behaving as an organization's pipeline configured it. A pipeline here is the scripts or Terraform configuration calling the Claude Tag API, which is a beta for Claude Enterprise organizations only. The mode works by stopping most manual Claude Tag changes in claude.ai and Slack. It is not a complete lock: exceptions exist, and editing what a Claude Tag Bundle holds is one change that people can still make.